**Worked example: sending information to Paycor from Claude**

Suppose a Paycor user has added Paycor WISE Assistant, a plugin from the Claude plugin marketplace on claude.com that brings Paycor's AI-powered assistant into Claude. Its listing says that the assistant answers HR and payroll questions, finds workforce insights and helps users finish common Paycor workflow tasks. The plugin contains three skills, meaning named components with a stated purpose: `upload-to-wise`, `send-excel-data-to-wise` and `ask-wise`. This example follows two requests that involve the first two.

**First request: a document.** The user writes, "upload this signed form to Paycor". The aim is to put a document into the user's Paycor records, and `upload-to-wise` is the skill intended for that aim. It would be the same skill if the user had written "attach this certificate to employee Z" or had asked to file a W-4.

**Second request: workbook data.** Later the user opens a workbook in Microsoft Excel and works with Claude through Claude for Excel, the Claude add-in that runs inside Excel. In that setting the workbook is open and there is no file access. The user wants the data in the workbook sent to WISE, which is the case that `send-excel-data-to-wise` is written for.

**What separates the two.** One request concerns a document bound for Paycor records, and the other concerns data held in an open workbook. The Excel skill also carries a limit on where it applies: it is only for Claude for Excel.